**Handover notes: leaving the openshell-policy demo behind**

The demo in `managed-agents/self-hosted-sandboxes/openshell-policy` (GitHub repository anthropics/claude-quickstarts) leaves running services, sandboxes, local files and workspace objects behind it. These notes cover what to remove before starting on your own agents, and what not to copy.

*Services and sandboxes.* Press Ctrl-C in the terminals of the dispatcher, the reviewer and the audit collector. Then delete every sandbox that the selector `app=openshell-policy` lists and clear the local state:

```sh
openshell sandbox list --selector app=openshell-policy --names | while read -r name; do openshell sandbox delete "$name"; done
rm -rf state/demo state/ocsf state/denied state/audit state/ledger.jsonl state/environments.yaml
```

*Workspace objects.* Those commands do not touch the agents and environments that `make apply` created. They stay in the workspace until someone archives them in the Console.

*The policy copy.* The first path in the `rm` line matters for later work. The demo never changes the tracked `policy/` tree. Instead, `make keys` copies the tree to `state/demo/`, and each `make` target uses the copy while it exists. It has to be gone before you start on your own profiles. Two aids catch a forgotten copy: `make check` and `make sign` say when they are reading it and fail if `policy/` changed after it was made, and `agentpolicy status` prints which policy directory and ledger it used.

*The demo agent's settings.* The demo sets out to show one control, the sandbox. Its agent's `bash` tool stays on `always_allow`, the toolset's default, and no budget is set on its sessions. The README's advice is to set both for your own agents, following the security guide.